Streaming, the thinking display, a status line and a spoken holding phrase are levers for what a user sees or hears while waiting on a Claude API response. They target the silence before the first visible output. Having no thinking up front addresses the same gap. These changes affect how long the wait feels more than how long it actually is, and a thinking display setting can delay the first text.